Luis and Dana are splitting a project for a veterinary clinic chain. Luis builds the HTTP service that holds appointment calendars, and Dana builds the assistant app that reads them for a signed-in receptionist. Their OAuth library asks each of them to declare what part they play, and they disagree about the answer.

The Model Context Protocol (MCP) authorization specification, version 2026-07-28, assigns the parts. A protected MCP server acts as an OAuth 2.1 resource server: it accepts protected resource requests that use access tokens and responds to them. That is Luis's service. An MCP client acts as an OAuth 2.1 client: it makes protected resource requests on behalf of a resource owner. That is Dana's app, acting for the owner of the calendar data.

Issuing the access tokens belongs to a third role, the authorization server.